**Say the other end goes quiet and stops answering pings. How does the Zoom plugin's RTMS bot notice, and what does it do?**

A second timer handles that. Besides the interval that sends pings, `setupKeepAlive` in the Zoom plugin's RTMS (Real-Time Media Streams) bot example runs a check every 1000 ms on the time since the last pong, the reply to a ping. Once that gap exceeds `config.keepalive_timeout_ms`, the bot clears both timers and closes the socket with code 1000:

```javascript
timeoutCheck = setInterval(() => {
    const timeSinceLastPong = Date.now() - lastPongReceived;

    if (timeSinceLastPong > config.keepalive_timeout_ms) {
        console.error('[KEEPALIVE] Pong timeout, closing connection');
        clearInterval(keepAliveInterval);
        clearInterval(timeoutCheck);
        ws.close(1000, 'Keep-alive timeout');
    }
}, 1000);
```

Both intervals, `keepAliveInterval` and `timeoutCheck`, are also cleared whenever the socket's `close` event fires.